**People keep pinging me on Slack with little "can we do this?" questions. Does Claude's Product Legal plugin handle those, or only formal reviews?**

The Product Legal plugin has a skill built for those messages, called is-this-a-problem. It gives a fast answer to the quick Slack-style question by pattern-matching against your risk calibration, which the plugin's cold-start interview learns from your past reviews. Phrases that trigger the skill include "is this a problem", "quick question" and "can we do X". A full review of a launch is a separate skill in the same plugin, named launch-review.